Lacking a hook that returns tool results, Ruby code using the Claude API's beta tool runner catches failures by advancing one turn at a time with `next_message`. After each step the tools have run, and their results sit in an unsent user-role message. The loop below logs errors and lets Claude respond; raising there would stop the run. It exits on a missing message or a stop reason other than `:tool_use`. The results are read from `runner.params[:messages].last`.

```ruby
loop do
  message = runner.next_message
  break unless message

  last = runner.params[:messages].last
  if last && last[:role] == :user && last[:content].is_a?(Array)
    last[:content].each do |block|
      if block[:type] == :tool_result && block[:is_error]
        logger.error("Tool error: #{block[:content]}")
      end
    end
  end

  break if message.stop_reason != :tool_use
end
```